The returns-analysis skill belongs to the valuation-reviewer agent plugin in Anthropic's GitHub repository anthropics/financial-services, where it lives at `plugins/agent-plugins/valuation-reviewer/skills/returns-analysis/SKILL.md`. It builds quick sensitivity tables of IRR (internal rate of return) and MOIC (multiple on invested capital) for evaluating private equity deals. Returns are modeled across five kinds of scenario: entry multiple, leverage, exit multiple, growth and hold period.